Adding a marketplace and installing a plugin from it can be a single shell command in Claude Code v2.1.292 or later. Name the plugin in its bare form and point at the marketplace's source. Claude Code adds the marketplace when it is missing, then installs the plugin from it. The flag that does this on `claude plugin install` is `--marketplace`.

```bash
claude plugin install <plugin> --marketplace <source>
```